Where does the output of a finished bulk job actually live? A developer at a tenant-maintenance portal had Claude sort 70,000 repair tickets by trade, sees that processing has ended, and finds no replies in the batch object itself.

The Message Batches API makes results downloadable at the `results_url` property on the Message Batch; it is `null` in the response to creating the batch. The Console offers the download too, provided the organization's permissions allow it. Results can be large, so streaming them is recommended over fetching everything at once. The Python SDK streams in memory-efficient chunks:

```python
import anthropic

client = anthropic.Anthropic()
for result in client.messages.batches.results("msgbatch_01HkcTjaV5uDC8jWR4ZsDV8d"):
    print(result.custom_id, result.result.type)
```

Each ticket's result is handled as it arrives.